Egress rules on a Kubernetes cluster have to allow two destinations before it can host a Claude Platform MCP tunnel, a research preview feature. The first is `api.anthropic.com` over TCP port 443, and the second is the tunnel edge on port 7844, for TCP and UDP alike. The cluster must also reach one or more running MCP servers at whatever addresses appear in `gateway.config.routes`. With those in place and `helm` and `kubectl` able to deploy to the cluster, the infrastructure is ready for Anthropic's MCP tunnel Helm chart.